Counting the cache markers visible in a continue request's body can understate its total. Say a Claude message thread (beta server-held conversation, header `message-threads-2026-08-12`) was created with three breakpoints spread over the system prompt and tool definitions. A continue request that sends top-level `cache_control` is already at the limit of 4, and one more marker returns a 400 `thread_unsupported_request`. The unseen three are the create request's `system` and `tools` breakpoints, which count on each continue request although those fields aren't resent.